**Q: With the Claude Cookbook's parallel workflow, do I get one combined report back? And since the calls run concurrently, won't the order be scrambled?**

Neither happens. In the Python notebook "Basic workflows" (December 19, 2024), the `parallel()` helper returns one separate analysis per input, in the order of the input list. It submits the LLM calls in that order and collects the results from the same list:

```python
futures = [executor.submit(llm_call, f"{prompt}\nInput: {x}") for x in inputs]
return [f.result() for f in futures]
```

For the stakeholder example, that order is Customers, Employees, Investors, Suppliers. The example then prints the four analyses one after another and has no step that merges or synthesizes them, so a combined report is something you would add yourself. The implementation is a sample, not production code.